**Decision guide: four choices Stripe faced in deploying AI coding assistants**

Anthropic's case study on Stripe's deployment of Claude Code, Anthropic's coding assistant, records several decisions that an infrastructure team meets in such a rollout, along with the answers given by Scott MacVicar's developer infrastructure team.

**One tool or several?** Stripe chose several and enabled six coding assistants. Product engineers want an in-editor experience, while infrastructure engineers prefer the command line, and forcing everyone into one tool would have left productivity on the table. MacVicar said the company was "going broad" and had not begun consolidating.

**Open installation or controlled installation?** Stripe chose control. It needed a command-line-native assistant that satisfied enterprise security requirements, and it could not let engineers install anything they liked. Arbitrary JavaScript packages on corporate laptops were an unacceptable risk given the real concern about supply chain attacks, and security concerns initially blocked the deployment of Claude Code.

**Give up on a blocked tool or work with the vendor?** Stripe worked with the vendor. MacVicar collaborated directly with Anthropic on a signed enterprise binary of Claude Code, which took two to three months of testing and iteration. Because the binary bypassed the npm dependency chain, the JavaScript packages that had raised the security concerns, it could be deployed safely across the organization.

**Is tooling enough, or is education needed too?** Stripe invested in education, which turned out to be a bigger challenge than the technical work. Engineers at first saw the assistants as replacements for themselves and, in MacVicar's words, "don't quite give it the right amount of context."